A school district's bus-timetable checker has stayed on an older Claude model, one that predates Opus 4.6 and Sonnet 4.6. Its maintainer pads prompts with "think step by step" and wants real reasoning before the answer. On older models, the Claude API provides extended thinking through a fixed budget: `thinking` is set to type `enabled`, with `budget_tokens` giving the token allowance. The budget must be at least 1024 and must stay below `max_tokens`.

```python
response = client.messages.create(
    model=OLDER_MODEL,  # the older Claude model in use
    max_tokens=16000,
    thinking={"type": "enabled", "budget_tokens": 4000},
    messages=[{"role": "user", "content": "Do any of these routes overlap?..."}],
)
```

This Python SDK pattern belongs to the older models. If the checker moves to Fable / Mythos 5/5.1/5.2, Opus 4.6+ or Sonnet 4.6+, it should use adaptive thinking, `thinking={"type": "adaptive"}`, in place of the budget.